**Q: We're running "Ship Your First Managed Agent" with a room full of people on one API key. What stops everyone's resources from getting mixed up?**

The workshop anticipates this. Its `AGENTS.md`, in Anthropic's anthropics/cwc-workshops repository, notes that a whole room may share one API key, and it gives the coding agent three requirements for creating anything in the cloud:

- Cloud resources are created only through `state.sync(...)`.
- Every `name=` uses `state.name(...)`.
- Every `metadata=` uses `state.owner()`.

According to `AGENTS.md`, this is what keeps people's Claude Managed Agents resources apart. The file `state.py` is also one of the fixed files that the coding agent is told not to edit.